**Creating, inspecting and finding BigQuery datasets**

A new BigQuery dataset is described by a body with the field names below, as outlined in the bigquery-api skill of claude-tag-plugins, and sent with `POST /projects/{p}/datasets` (`{p}` is the project).

```
{"datasetReference":{"projectId","datasetId"},"location":"US","description","defaultTableExpirationMs","labels"}
```

To see an existing dataset's ACLs in `access[]`, along with its `labels`, `location` and `defaultTableExpirationMs`, the call is `GET /projects/{p}/datasets/{d}`, where `{d}` identifies the dataset. Finding datasets by label with `filter` (`labels.key:value`), including hidden ones with `all`, or paging with `maxResults` and `pageToken` happens on `GET /projects/{p}/datasets`.